**Comparing cost with the cap from a single event**

Can one event show both what a Claude Managed Agents (beta) session has consumed and the ceiling it runs under? Yes, provided the session has a budget. One snapshot carries the `budget` next to the tracked `list_cost` (spend at public list rates). It also gives token totals so far, running time as `active_seconds`, and two request counts nested in `server_tool_use`: `web_search_requests` and `web_fetch_requests`. All values are cumulative for the session, and the event that delivers them is `session.usage`.